Claude Opus has seven versions that work with Enterprise Frontier Safeguards (EFS) for customer traffic, the arrangement in which a company offers EFS to its own customers. On the Claude API and Claude Models on Google Cloud (Anthropic managed), the supported versions are Opus 5.6, Opus 5.5, Opus 5, Opus 4.8, Opus 4.7, Opus 4.6 and Opus 4.5. This support is in beta and runs on the Messages API. Neither Amazon Bedrock (bedrock-runtime) nor Claude Models on Google Cloud (Google managed) lists any Opus model for EFS.